**Cleaning up after a Managed Agents budget demo**

Once a Claude Managed Agents walkthrough is finished, the session and environment it created can be archived. The Claude Cookbook's July 23, 2026 notebook on session spend caps does this in three steps: it waits until the session's status is idle, archives the session, and archives the environment. In the Anthropic Python SDK, those last two steps are `client.beta.sessions.archive` and `client.beta.environments.archive`, shown here with `session` and `env` as the objects created earlier and the session already idle.

```python
BETAS = ["managed-agents-2026-04-01"]
client.beta.sessions.archive(session.id, betas=BETAS)
client.beta.environments.archive(env.id, betas=BETAS)
```